Rafael is building a route map for a cycling club's trips. Members type a town name, and he needs a location to drop a pin on. He would also like to limit matches to one country when a trip stays within its borders.

He can turn to `city-search`, part of the Amadeus Travel Builder plugin for Claude that Amadeus makes. As the marketplace listing describes it, this component is for writing application code that calls the Amadeus Travel Builder APIs to match a typed city keyword to cities. The search can optionally be scoped to a country. Matches come with their coordinates, and with their IATA city code when they have one.

The coordinates give Rafael his map pins. Since the IATA city code is present only where a city has one, his code should not expect it on every match.